In a shared drive at an energy-audit reporting company sits a signed agreement with Anthropic about not retaining data. It was never accepted through a web portal. Now a developer has had two new workspaces created on the Claude API to split client firms into eligible and ineligible groups, and is about to point production at them.

How the agreement was signed changes the next step. A company that signed its zero data retention (ZDR) terms outside the Verification Portal should ask its Anthropic account team before it sends traffic through a newly created workspace. The developer therefore holds the deploy, tells the account team about the new workspaces, and asks about them first. This applies wherever end-customer traffic is separated by workspace: the Claude API, Claude Platform on AWS, and Claude Models on Google Cloud (Anthropic managed).